A developer building a deployment assistant lets the agent request rollbacks through a tool implemented in her own backend. Her first event loop executes every request the moment it arrives, and she worries that a rollback could fire when it was supposed to wait for approval or be blocked outright.

Claude Managed Agents, whose Go SDK calls sit under `client.Beta`, puts the verdict on the request itself. A custom tool is one that the application executes on the agent's behalf, and each call to it appears in the session as an `agent.custom_tool_use` event carrying an `evaluated_permission`. Her handler should read that value before doing anything else. If it is `ask`, the call has to be confirmed first, and the tool runs only afterward. If it is `deny`, her code does not run the tool and does not send a result for that call either.